**Q: The cost report shows two money fields, `amount` and `list_amount`. How do they differ for a linked customer's requests?**

They differ in whether the payer affects them. On the cost endpoint of the Usage and Cost Analytics API, `list_amount` is the request's list price no matter who pays. `amount` reflects your own cost, so for an app using Claude Platform OAuth Linked billing (beta) the fields read like this:

| Payer | `amount` | `list_amount` |
| --- | --- | --- |
| Your organization | The request's cost | List price |
| The linked customer | 0 | List price |

When you pay, `amount` measures the same thing as **Your spend** on the Claude Console's User profiles page, which is your cost before Anthropic applies credits.